In the alts-brief skill of Anthropic's Claude for Financial Advisors plugin, a platform's disclaimer can appear only as a link. If a read returned a link to that platform's own disclaimer or terms page, the whole link goes into the platform's entry in the Sources line, which lists the platforms read. If no read returned one, the brief says nothing about that platform's disclaimer. Qualifiers on a figure, such as an as-of date, "estimate", "approximately" or the platform's name for a metric, are not disclaimers and remain with the figure.